**My Claude eval takes hours to finish**

*Our eval loops over cases one at a time and calls the Claude API for each. A full pass eats an afternoon. I assumed sequential was the safe option because of rate limits. Is it?*

Sequential isn't necessary. Run the cases concurrently and put a bound on how many requests are in flight at once. In Python, something like an `asyncio.Semaphore` does this; set it near your account's rate limit. With that bound in place, a full pass should finish in minutes rather than hours. The speed matters for more than convenience: fast turnaround is what makes it practical to look at a result, change the app, and run the eval again.